**Q: Our script treats `could_not_check` as "we failed to prove we own the domain." Is that a fair reading?**

It isn't. On a `claude_directory_domain_checked` activity in the Compliance API feed (`GET /v1/compliance/activities`), which records a check of a domain name the organization added, `result` has four values:

- `proven`: the DNS TXT record that proves control was found.
- `not_proven`: the domain's DNS gave a usable answer, and that record was not in it.
- `could_not_check`: the check got no usable answer from the domain's DNS.
- `unspecified`.

`could_not_check` says nothing about who controls the domain name, so your script should keep it apart from `not_proven`, where DNS did answer and the proof was missing.